**Which API routes do the Managed Agents ZDR and HIPAA statuses cover? Just sessions?**

Sessions are one of three. The data handling status for Claude Managed Agents (beta) applies to these endpoints:

```text
/v1/agents
/v1/sessions
/v1/environments
```

All three share the same two statuses. For zero data retention (ZDR), they are not eligible, with an exception only for self-hosted Managed Agents under Legacy ZDR. For HIPAA, they are not eligible, and that holds across every Managed Agents sub-feature. When you map which of your API calls fall under these terms, include requests to `/v1/agents` and `/v1/environments` along with those to `/v1/sessions`.